**Q: Is there a deadline for the Claude API restrictions on `limited` cloud sandboxes in Managed Agents, or can this wait until next quarter?**

The date to plan around is December 14, 2026. In Claude Managed Agents (beta, header `managed-agents-2026-04-01`), the Claude API rejects some calls that come from code running in a `limited` cloud sandbox. Before that date it lets many of those same calls through, so a passing test doesn't mean a call is safe to leave where it is. Move the affected calls out of the sandbox ahead of the deadline.

Scope the work to every Claude credential. Claude API access tokens and other Claude credentials can fail on the same calls as API keys, so include them in the migration too.